Deciding which subagents in a multi-agent system could be folded into the main agent loop involves identifying the patterns the agent uses, evaluating alternatives and verifying which approach is best. A guided workflow walks Claude Platform builders through those three steps, and a mock-system demo lets them try it before running it on their own agent. Anthropic offers this workflow as the migration kit, introduced in its October 22, 2026 article "Building agents: When to fold subagents into your main agent loop."